"Claim Intake & Documentation Requirements" is Section 2 of the sample Acme Insurance manual, a piece of sample data in the `cost_optimization/assets` folder of Anthropic's Claude Cookbooks. It first lists what the made-up insurer requires in every First Notice of Loss (FNOL), including the policy number, the date, time and location of the loss, and photos of damage. After those universal items, it lists additional documentation by claim type, and collision and comprehensive claims come first.